**Question:** I just lengthened the session retention periods. Do users have to restart Claude Desktop, and is deletion stopped right away?

**Answer:** No restart is needed, but it isn't instant. A running Claude Desktop on third-party (3P) app picks up a change made on a server at its next configuration check, which happens every 10 minutes by default. A change to an MDM profile takes effect once the profile arrives on the device. From that point the app stops deleting under the old period. In the gap before it sees the new values of `chatSessionRetentionDays`, `taskSessionRetentionDays`, or `codeSessionRetentionDays`, it can still delete idle sessions under the previous period, and deleted sessions can't be recovered.